HTTP `400` on a Claude API user profile update that marks a customer as eligible for zero data retention (ZDR) has four causes:

- The `platform-efs-attestation-2026-11-05` beta header is missing.
- The `elst_` ID, which names an eligibility list version, is either not a published version or a retired one.
- Your organization lacks access to the eligibility list.
- You sent the `policy` value although your organization has to name a list version.